Three fast tests can be run on a Zoom Video SDK Flutter app before deep debugging. Does one end-to-end pass of issuing a token and joining succeed? Do publishing and subscribing to audio and video finish with the callbacks that were expected? Can the app leave and rejoin with no listener or stream state leaking? The Zoom plugin for Claude, in the anthropics/knowledge-work-plugins repository, lists these as the quick probes of its Video SDK Flutter preflight runbook.